A nurse in Lisbon named Inês asked Claude for audiobooks about mountaineering history, followed one of the results, and found herself on a different storefront than she expected. Her cousin in Chicago had mentioned a particular title, and she wondered whether she would be able to get it too.

The listing for the Audible connector, the Claude marketplace add-on that gives audiobook recommendations and previews from Audible, addresses both points in a note: "If you're outside the United States, results may redirect you to your local marketplace. Audiobook availability varies by region."

Since Inês is outside the United States, being sent to her local Audible marketplace is something the listing says may happen. A book her cousin can find in Chicago is not guaranteed to be offered where she lives, so she checks the title in her local marketplace.